`setup-coverage` is the skill in the Codacy plugin for Claude Code that sets up test coverage reporting in a repository and configures upload to Codacy. It first detects the testing frameworks, CI/CD pipelines, and coverage gaps that are present. It then adds the missing pieces needed to generate coverage and upload it.